**Question:** Fewer prompt tokens, smaller bill. That's just arithmetic, right? I gutted the opening instructions of my Claude agent and cost per run barely moved.

**Answer:** The arithmetic leaves out what may be the binding factors. An agent's per-run cost can be set by how many turns it takes and how much its context grows along the way, with the opener text contributing little. That was the explanation in one measured case: all the scaffolding in a dated opener, including forced plan files and a forced-reasoning ritual, was deleted, and the savings were nil because turn count and context growth bound the cost. It is a single case and your agent may differ, so measure on your own eval before deciding that the opener is the place to cut.